A Helm deployment of a Claude Enterprise MCP tunnel has to know which tunnel it serves, which Kubernetes Secrets hold its tokens, and which servers it routes to. The tokens themselves stay out of the file, which names the Secrets `tunnel-connect` (connect token) and `tunnel-setup` (setup token). These settings go in `values.yaml`:

```yaml
tunnel:
  id: tnl_01...
  domain: abc123.tunnel.anthropic.com
  connectTokenSecret: tunnel-connect
certificates:
  setupTokenSecret: tunnel-setup
gateway:
  config:
    routes:
      docs: http://docs-mcp.example.corp:8080
      search: http://10.0.12.7:9000
```